**After switching our Helm-deployed Claude Enterprise MCP tunnel to the right tunnel ID, I created a new connect token Secret. Which Secrets can I delete now? I'm tempted to clear out `mcp-tunnel` too.**

Leave `mcp-tunnel` alone; that Secret must be kept. The one to delete is the old connect token Secret, whose name you recorded from `tunnel.connectTokenSecret` before switching to the new Secret. This applies only if you stored a new connect token during the correction. If you didn't, there is no old connect token Secret to remove.

Separately, any `tunnel-setup` Secret is deleted earlier in the cleanup, when the setup tokens are revoked. An install with a different install name uses that name in place of `mcp-tunnel`. Research preview tunnels require release 3.0.0 or later for this procedure.